Before a contract review begins, there is a choice of which skills will run and which exhibits go with each skill. A user of the commercial-legal plugin in Anthropic's claude-for-legal repository can have the reviewer check that choice with them first or let it go ahead without asking. The cold-start interview raises the question among its review workflow preferences. Confirming first is the default, because the setting that controls it, `confirm_routing`, starts out on.